The address mcp.gleap.ai is where the Gleap connector connects, and that connector ships as part of the Gleap plugin on the Claude marketplace. Alongside it come two skills, one for each half of the support work that the plugin handles. Writing ticket responses falls to `draft-support-reply`, while sorting through the inbox is the job of `triage-inbox`.